Before each release of a mobile game, a developer copies open tickets from the studio's issue tracker and pastes them into Claude Code, along with the same instructions for writing patch notes. She wonders whether a reusable script could fetch the tickets itself.

An Agent Skill fits. It packages instructions, metadata and optional scripts that Claude uses automatically when relevant. In Claude Code, Skills have full network access, the same as any other program on the user's computer, so the script can reach the tracker just as another program on her machine could. She can keep the Skill in `.claude/skills/` for the project or in `~/.claude/skills/` for personal use. This access is specific to Claude Code: on the Claude API, Skills cannot make external API calls or access the internet.